**Tired of copying text out of other apps**

Sam manages a podcast production team. Episode plans live in Notion, discussion happens in Slack, and scripts sit in Google Workspace. To get Claude's help with a weekly status summary, Sam copies chunks from all three and pastes them into the chat, and the pasted text is out of date by the next day.

Connectors remove that step. They link Claude, Anthropic's AI assistant, to your tools, including Google Workspace, Slack, Notion, and many more, so that Claude can work with your actual data. Sam can open the Connector Directory, which is where you browse and connect your tools, and connect the three that the team uses. The weekly summary can then draw on the team's real plans, messages and scripts instead of hand-copied excerpts.